A platform engineer at a shipping company has used Claude Managed Agents, the agents Anthropic runs with server-side sessions, sandboxed tools and an event stream. She now wants sessions to run on machines or cloud accounts her team controls, and she wants working examples to read first.

Anthropic's `claude-quickstarts` repository on GitHub has them in `managed-agents/self-hosted-sandboxes`. The demos fall into two groups, by what starts a sandbox:

- Four poller demos, in which a host process polls a work queue: `docker/`, `docker-memory/`, `archil/` and `openshell/`.
- Five variants started by a webhook, each on a provider's compute: `cloudflare-containers/`, `cloudflare-worker/`, `daytona/`, `modal/` and `vercel/`.

If she has a host that runs Docker, `docker/` is the baseline. If she would rather deploy a handler that Anthropic notifies, she picks a webhook variant, whose README is a runbook: deploy, register the webhook, test.